**Where to put a correction after three turns**

A user wants to correct something said on turn 2 of a chat with Claude Haiku 5.5, which has preserved thinking and has already produced thinking 1, 2, and 3. Rewriting turn 2's message spares thinking 1 but invalidates 2 and 3. Putting the correction into `system`, or touching `tools`, invalidates all three. Sending it as an added message 4 invalidates nothing. Whichever route is taken, the new thinking 4 is valid. These outcomes follow from the Claude API's prefix check on thinking blocks.